Agent productivity and cost per ticket are success criteria for a support ticket routing system such as one built with Claude. Agent productivity is tracked as tickets resolved per agent per day or hour, and the aim is a 10–20 percent improvement after a new routing system is implemented. Cost per ticket is the average cost to resolve each ticket. Benchmarks vary widely, but many organizations aim for a 10–15 percent reduction after improving their routing.